Security is one of four review dimensions in the code-review skill of the Engineering plugin, published in Anthropic's knowledge-work-plugins repository. Under this heading the skill lists SQL injection, XSS (cross-site scripting), CSRF (cross-site request forgery), authentication and authorization flaws, secrets or credentials in code, insecure deserialization, path traversal, and SSRF (server-side request forgery). The other three dimensions are performance, correctness and maintainability.